**How the example command hook scripts in plugin-dev work**

The command hook scripts shown in the plugin-dev hook migration guide for Claude Code plugins follow one pattern. They read the hook input from stdin with `input=$(cat)` and pull out a field with jq: `.tool_input.command` for Bash, `.tool_input.file_path` for Write. To reject an operation, they write a message or a JSON object to stderr and run `exit 2`. The Write example begins like this:

```bash
#!/bin/bash
input=$(cat)
file_path=$(echo "$input" | jq -r '.tool_input.file_path')

# Check for path traversal
if [[ "$file_path" == *".."* ]]; then
  echo '{"decision": "deny", "reason": "Path traversal detected"}' >&2
  exit 2
fi
```